**A colleague mentioned a Claude plugin with "Odds-Maker" in the name, and I can't tell from the title what it's for. What does it actually claim to do?**

That would be "What If the Odds-Maker Built This," a plugin by Lex from SigmaStudioz in the Claude marketplace. Its listing states the purpose in one phrase: "Run the numbers before the opinion." The idea, as the listing presents it, is that calculation comes first and the judgment follows.

Four things are named as the numbers to run. The first is expected value, and the second is break-even. The third is how much the sample can tell, meaning how far the data at hand supports a conclusion. The last is the one variable that flips the decision. These are the listing's own claims about the plugin's scope.